All the Azure and Claude Console setup is finished for an aquarium's exhibit-caption writer, a Python app on Azure Kubernetes Service with Entra Workload Identity. What remains is making the client sign in with the pod's identity.

In the Anthropic Python SDK, Workload Identity Federation is configured by passing `WorkloadIdentityCredentials` as `credentials`. Its provider function returns the Microsoft Entra access token as a string:

```python
import os
from pathlib import Path

import anthropic
import requests
from anthropic import WorkloadIdentityCredentials


def fetch_entra_token_via_federation() -> str:
    federated_token = Path(os.environ["AZURE_FEDERATED_TOKEN_FILE"]).read_text()
    response = requests.post(
        f"https://login.microsoftonline.com/{os.environ['AZURE_TENANT_ID']}/oauth2/v2.0/token",
        data={
            "client_id": os.environ["AZURE_CLIENT_ID"],
            "grant_type": "client_credentials",
            "scope": "api://<APP_ID>/.default",
            "client_assertion_type": "urn:ietf:params:oauth:client-assertion-type:jwt-bearer",
            "client_assertion": federated_token,
        },
        timeout=5,
    )
    response.raise_for_status()
    return response.json()["access_token"]


client = anthropic.Anthropic(
    credentials=WorkloadIdentityCredentials(
        identity_token_provider=fetch_entra_token_via_federation,
        federation_rule_id=os.environ["ANTHROPIC_FEDERATION_RULE_ID"],
        organization_id=os.environ["ANTHROPIC_ORGANIZATION_ID"],
        service_account_id=os.environ["ANTHROPIC_SERVICE_ACCOUNT_ID"],
        workspace_id=os.environ.get("ANTHROPIC_WORKSPACE_ID"),
    ),
)

message = client.messages.create(
    model="claude-opus-5-6",
    max_tokens=1024,
    messages=[{"role": "user", "content": "Write a caption for the jellyfish tank."}],
)
```

`<APP_ID>` is the client ID of the app registration representing the Claude API audience. Calls to `client.messages.create(...)` work as usual, and the SDK handles the Anthropic token exchange and refresh.